**We've got a Claude Managed Agent deployed, and I'd love a second look at its configuration. Can something check it against Anthropic's security recommendations?**

Use the `managed-agents-secure` subcommand, which belongs to the `claude-api` skill that comes bundled with Claude Code:

```text
/claude-api managed-agents-secure
```

It takes an agent from Claude Managed Agents (beta) and checks how its settings line up with the guide titled "Secure your Managed Agents deployment". The check needs to know which agent you mean. You can type the agent's ID directly after `managed-agents-secure`. If you leave the ID off, the skill prompts you for it.